**Legal hold in Claude Desktop on 3P: is `sessionRetentionHold` still the setting to use?**

No. `sessionRetentionHold` stops working on December 17, 2026, so a hold that depends on it won't last past that date. For the users on hold, set three retention periods to 3650 days: chat, Cowork, and Code.

Claude Desktop on 3P is the desktop app configured to send inference through a third-party provider. It stores conversation history, projects, and memory on each user's computer. Retention and legal hold are therefore decisions about data on devices, and admins moving from Claude Enterprise should settle them before the pilot.